**Turning free-text invoices into fields with Claude**

*We receive invoices as loose plain text, and every vendor lays them out differently. I'd love to end up with invoice number, date, customer and so on as values my app can use. Which Claude Platform feature fits this job?*

Structured outputs fit it. The feature makes Claude's response follow a JSON schema that you include in the request, and data extraction is one of its uses: unstructured text goes in, and fields that your code can read come out. For an invoice, define a schema with the invoice number, date, customer name, line items and total, then send the invoice text in a message to a supported model such as `claude-opus-5-6`. Your application reads those named fields from the response.